Two people on a newspaper's data desk disagree about whose settings win when a reporter tags `@Claude` in their Slack channel. One says the company-wide settings always rule; the other says the channel's do. The config-guide skill of Anthropic's claude-tag-troubleshoot plugin gives the order. Configuration is resolved along a chain: first the channel agent scope, if one exists, then the workspace agent scope, if one exists, and finally the org-level agent, which always exists. An agent scope is an overlay bound to one channel or one workspace, and the org-level agent is the organization's single base agent. The most specific scope is consulted first, and anything it leaves unset falls back toward the org-level agent. To trace a setting, the data desk starts at their channel's scope, moves to the workspace and ends at the organization.